**Troubleshooting: type errors in `client.Organization` calls (Anthropic Go SDK)**

*Symptom: an analytics params type is undefined.* In anthropic-sdk-go the resource on the client is plural, but the params type uses the singular. `client.Organization.Analytics.Connectors.List` (GET /v1/organizations/analytics/connectors) takes `anthropic.OrganizationAnalyticsConnectorListParams`. `Plugins.List` (GET /v1/organizations/analytics/plugins) takes `anthropic.OrganizationAnalyticsPluginListParams`. `Skills.List` (GET /v1/organizations/analytics/skills) and `Artifacts.List` (GET /v1/organizations/analytics/artifacts) take `anthropic.OrganizationAnalyticsSkillListParams` and `anthropic.OrganizationAnalyticsArtifactListParams`.

*Symptom: an analytics result will not assign to your variable.* Those four methods return a `*pagination.PageCursor`, the SDK's generic page, and each has its own item type: `anthropic.AnalyticsConnectorActivity` for connectors, `anthropic.AnalyticsPluginActivity` for plugins, `anthropic.AnalyticsSkillActivity` for skills and `anthropic.AnalyticsArtifactActivity` for artifacts.

*Symptom: the item type you guessed for summaries does not exist.* Summaries break the `...Activity` ending. `client.Organization.Analytics.Summaries.List` accepts `anthropic.OrganizationAnalyticsSummaryListParams`, requests GET /v1/organizations/analytics/summaries and returns `*pagination.PageCursor[anthropic.AnalyticsSingleDayActivitySummary]`.

*Symptom: too many arguments when reading a spend limit increase request.* Only the listing method takes a params struct. `client.Organization.SpendLimits.IncreaseRequests.List` expects `anthropic.OrganizationSpendLimitIncreaseRequestListParams`, calls GET /v1/organizations/spend_limit_increase_requests and returns a `*pagination.PageCursor[anthropic.SpendLimitIncreaseRequest]`. Its companion `Get` is given the context and the request ID alone. It reads /v1/organizations/spend_limit_increase_requests/{spend_limit_increase_request_id} with GET and returns one request, not a page:

```go
var req *anthropic.SpendLimitIncreaseRequest
req, err = client.Organization.SpendLimits.IncreaseRequests.Get(ctx, spendLimitIncreaseRequestID)
```